A property maintenance owner is about to approve this week's payments. Fourteen bills came in, the proposed run holds eleven, and he needs to know what became of the other three.

Anthropic's Small Business plugin covers this in its ap-processor skill, which tells Claude never to drop an excluded bill silently. Each held bill is listed with its reason, along with whether any are late and which need the vendor. The skill's good example:

```
Held 3: Johnstone (billed 12, received 8), Grainger (no receiving record),
Watsco (total unreadable). None of these are late yet. Two need the vendor.
```

The bad version presents a clean run of 11 bills and says nothing about the 3 held. A bill held back for a good reason still has a vendor waiting on it, the skill explains, and silence turns a careful exclusion into a late payment.